Changing the metadata on a single work item in the Claude API means sending a POST to that item's URL, with no extra segment after the work item ID. The update is applied with merge semantics.

```
POST /v1/environments/{environment_id}/work/{work_id}
```

The endpoint that does this is called Update Work Item in the beta Environments API, and its path takes both `environment_id` and `work_id`.